A chatbot, real-time application, or other interactive experience depends on the language model answering quickly. The wait from sending a prompt until the output arrives is called latency, a concept not unique to Claude. Several things can lengthen or shorten that wait: how complex the prompt and the generated answer are, the state of the network, the capabilities of the hardware, and how large the model is.